A repository whose `scripts/` folder holds Click command-line tools should get one more Click tool when it needs to evaluate its Claude app, while a project built around pytest should get a pytest test. Either way the code stays simple and does the same work, taking inputs through the app, grading what comes back, storing each case's result and printing a summary. That piece of code is the eval runner.